# Comparison: four credential changes in Claude Code 2.1.81 and 2.1.83

Two Claude Code releases touched credentials in four places. Each change concerns a different secret and a different part of the tool.

| Change | Version | What it governs |
|---|---|---|
| `--bare` | 2.1.81 | How a scripted `-p` call authenticates |
| CIMD support | 2.1.81 | OAuth with MCP servers |
| `CLAUDE_CODE_SUBPROCESS_ENV_SCRUB=1` | 2.1.83 | What subprocesses find in their environment |
| `manifest.userConfig` | 2.1.83 | How plugins collect and store options |

The `--bare` flag narrows the ways to sign in. It disables OAuth and keychain auth, leaving `ANTHROPIC_API_KEY` or an `apiKeyHelper` passed via `--settings` as the required alternatives. The flag also turns auto-memory fully off and skips hooks, LSP, plugin sync and skill directory walks. In 2.1.83, `--bare -p` reached the API request about 14% faster.

CIMD stands for Client ID Metadata Document, also labeled SEP-991. Support for it extends MCP OAuth to servers that lack Dynamic Client Registration.

The scrub variable removes secrets. When it is set to `1`, Anthropic and cloud provider credentials are stripped from the environments of the Bash tool, hooks and MCP stdio servers.

Plugin options deal with storing secrets. Once `manifest.userConfig` became available externally, plugins could ask for configuration at enable time. Anything flagged `sensitive: true` goes to the keychain on macOS and to a protected credentials file elsewhere.